After upgrading a dependency, the team behind a live-auction chat assistant sees two failures. Their async Python service reads raw responses and no longer gets parsed data where it used to. A second worker, which reaches Claude through Amazon Bedrock, now raises an error on a container where nobody ever set an AWS region.

Both come from version 1.0 of the Anthropic Python SDK, released August 20, 2026. On the async client, results obtained through `.with_raw_response` now have to be awaited when parsed:

```python
parsed = await response.parse()
```

Here `response` is the object that the `.with_raw_response` call returned.

The second failure involves `AnthropicBedrock`, the SDK's Bedrock client. Earlier versions defaulted to `us-east-1` when no AWS region was configured. Version 1.0 raises an error in that case. The worker had been relying on the default, so the fix is to configure its region explicitly.